`analysis-{i}` is the `custom_id` pattern in Anthropic's Python example of a Claude Message Batch with prompt caching. The loop `for i, question in enumerate(questions)` builds one `Request` per question. Each uses `model="claude-opus-5-6"`, `max_tokens=16000` and `system=shared_system`, a list of text blocks whose document block is marked with `cache_control`. The question is the sole user message.

```python
message_batch = client.messages.batches.create(
    requests=[
        Request(
            custom_id=f"analysis-{i}",
            params=MessageCreateParamsNonStreaming(
                model="claude-opus-5-6",
                max_tokens=16000,
                system=shared_system,
                messages=[{"role": "user", "content": question}]
            )
        )
        for i, question in enumerate(questions)
    ]
)
```